**Decision guide: choosing how to answer confirmation requests**

In Claude Managed Agents (beta), a tool call whose `evaluated_permission` is `"ask"` waits for a `user.tool_confirmation` event. How you notice the call and how you answer it depend on your setup.

| Situation | Approach |
| --- | --- |
| A person wants to answer from a terminal | Run `ant beta:sessions connect`, which shows the waiting call and sends the confirmation after you choose allow or deny. |
| Your service should be told about pauses | Subscribe to webhooks, which notify you when a session pauses for input. |
| The session has async tools | Answer upon receiving the tool-use event, using its ID, because `session.status_idle` might never come. |
| Several calls are waiting | Put multiple confirmations in one `events` request. |

Async tools also affect ordering. While one call waits, the agent's remaining work can proceed, and approving a later call can start it even though an earlier one is unanswered.

For programmatic answers, each confirmation carries the tool-use event ID in `tool_use_id` and a `result` of `"allow"` or `"deny"`; `deny_message` supplies the reason for a denial. This Python SDK request settles two calls together:

```python
client.beta.sessions.events.send(
    "sesn_011CZkZAtmR3yMPDzynEDxu7",
    events=[
        {
            "type": "user.tool_confirmation",
            "tool_use_id": "sevt_011CZkZbMpR8aS3Wtv5Yq2Ln",
            "result": "allow",
        },
        {
            "type": "user.tool_confirmation",
            "tool_use_id": "sevt_011CZkZcNqT9bT4Xuw6Zr3Mo",
            "result": "deny",
            "deny_message": "Do not create issues in the production project. Use the staging project.",
        },
    ],
)
```

The first call is permitted to run. The second is blocked, and the agent receives the staging-project instruction in its tool result.